**Which empty compaction results have no "change X and resend" fix?**

Two of them. When an on-demand compaction request to the Claude API (beta header `compact-2026-09-04`) returns a 200 without a summary, `stop_reason` explains it. A value of `"end_turn"` says the summarization call finished without producing any text. A value of `"refusal"` says the request was declined. For both, the recommended move is to keep your existing history, continue without a summary, and compact at a later point if you want.

A refusal can happen because summarizing gets no exemption: the call is subject to the same safeguards as every other request you send. To learn which policy category triggered it, read `stop_details` on the response.